**Once one command runs outside the sandbox, do the rest stay outside too?**

*I use sandboxing in Claude Code. Sometimes a single command has to run unsandboxed, and I've assumed everything after it is unsandboxed as well.*

That assumption is out of date. Claude Code 2.1.359 (January 5, 2027) improved sandboxing so that, after a command has to run outside the sandbox, Claude returns to running the following commands inside it.

A related change shipped in that version too. Exiting Claude Code, or pressing ←, began showing a warning when a sandboxed command that is still running would lose network access. That warning tells you about the loss before you leave the command behind.